**Before I add Broken Link Checker from the Claude marketplace: it's two pieces, one of which connects to an outside host, correct?**

Correct. The Broken Link Checker plugin lists two components under "What's included". The first is Pagespool for Broken Links, which connects to `api.pagespool.com`; that is the host you are thinking of. The second is named `broken-link-checker`, and its description says to use it before checking a website or a page for broken links, dead links, 404 errors or missing images. Both belong to one plugin, whose purpose is to find the broken links and missing images of a website, or of one page, and give a short list of repairs.